Updating a Claude Managed Agents memory store (a container for agent memories) on Amazon Bedrock from the command line uses AWS credentials and a regional host, `bedrock.$AWS_REGION.amazonaws.com`. The beta request below sends an empty JSON body, where `name`, `description` or `metadata` would go. Its signing method is AWS SigV4, turned on in curl by `--aws-sigv4 "aws:amz:$AWS_REGION:bedrock"`.

```bash
curl https://bedrock.$AWS_REGION.amazonaws.com/anthropic/v1/memory_stores/$MEMORY_STORE_ID \
    -H 'Content-Type: application/json' \
    -H 'anthropic-version: 2026-10-21' \
    -H 'anthropic-beta: managed-agents-2026-04-01' \
    --aws-sigv4 "aws:amz:$AWS_REGION:bedrock" \
    --user "$AWS_ACCESS_KEY_ID:$AWS_SECRET_ACCESS_KEY" \
    -H "x-amz-security-token: $AWS_SESSION_TOKEN" \
    -d '{}'
```